**Do I have to resend the whole external key config just to rename it?**

*I want to rename one of our organization's external keys. Will sending only the name wipe the other settings?*

No. The Claude API's Update External Key endpoint, `POST /v1/organizations/external_keys/{external_key_id}`, performs a partial update of an external key config (your organization's CMEK key configuration). Any field you omit from the request body keeps its current value, so a body with only `display_name` renames the config and leaves `geo` and `provider_config` untouched:

```bash
curl https://api.anthropic.com/v1/organizations/external_keys/$EXTERNAL_KEY_ID \
    -H 'Content-Type: application/json' \
    -H 'anthropic-version: 2026-10-21' \
    -H "Authorization: Bearer $ANTHROPIC_API_KEY" \
    -d '{"display_name": "prod-us-key"}'
```